A summer associate in her first week has been asked to start a first-coverage report with the team's Claude plugin. She is unsure what to type after the command, and she worries about what happens if she leaves it blank.

The command is `initiate`, from the equity-research plugin in Anthropic's anthropics/financial-services repository, described as "Create an initiating coverage report". Its argument is a company ticker, as the hint in its header shows:

```
argument-hint: "[company ticker]"
```

Both cases are covered by the command's instruction to Claude:

```
If a ticker is provided, use it. Otherwise ask the user which company to initiate on.
```

If she supplies the ticker, Claude is told to use it for the report. If she runs `initiate` with nothing after it, Claude is told to ask her which company to initiate on.